**Giving a Python research agent the lab's extras**

Dr. Osei, an ecologist, analyses field surveys with a Python script that drives Claude through the Claude Agent SDK. Her lab keeps two folders of custom routines for Claude, and she has been pasting their text into every prompt, which makes the script long and awkward to update.

Both folders are plugins, packages that extend Claude Code with skills, agents, hooks or MCP servers, so the SDK can load them directly. In the Python Agent SDK she imports `query` and `ClaudeAgentOptions` from `claude_agent_sdk` and passes a `plugins` list of dictionaries. Each has `"type": "local"`, the only accepted value, and a `"path"`. Messages arrive through `async for`:

```python
import asyncio
from claude_agent_sdk import query, ClaudeAgentOptions


async def main():
    async for message in query(
        prompt="Hello",
        options=ClaudeAgentOptions(
            plugins=[
                {"type": "local", "path": "./my-plugin"},
                {"type": "local", "path": "/absolute/path/to/another-plugin"},
            ]
        ),
    ):
        pass


asyncio.run(main())
```